**Who on our team is actually allowed to hook Claude Tag up to our AWS role? I assumed any admin could do it.**

Being an admin isn't enough on its own. A federated connection in Claude Tag is made in the console by either an organization Owner or an admin who has full Claude Tag management permission. The same requirement covers every connection type under **Federated agent access**: a gateway, an AWS role, a Google Cloud identity, or an authorization server.

A federated connection lets Claude Tag's agent identity authenticate to your systems with a short-lived signed token. If you hold neither role, ask an Owner or a fully permissioned Claude Tag admin to complete the console step.